A recruiting-software company ships a résumé parser on the Claude Messages API. Its staff also chat on claude.ai Enterprise seats, a few use Claude in Chrome, and one contractor has a personal Max plan. A developer drafting an inventory marks all of these as leaving a record when Anthropic employees view the content.

Most of those marks are wrong. Access Transparency, which reports human views by Anthropic personnel as `anthropic_access` activities through the Compliance API, does not cover Claude for Enterprise and Claude Apps. That group includes claude.ai Enterprise seats, Claude for Work, Cowork and Claude in Chrome. The consumer plans are excluded too: Claude Free, Pro, Max and Ultra. Covered content is prompts and responses sent through the Claude Messages API or Claude Code sessions on eligible features and surfaces, so the parser is the only candidate among these entries.